**Q: I thought the Claude Academy Amazon Bedrock course was purely about API calls. Would I need to look elsewhere for Claude Code or Computer Use?**

The course includes lessons on both. In "Claude with Amazon Bedrock" on Claude Academy, they belong to the "Agents" module, which comes just before the final assessment quiz. Its seven lessons are:

- Claude Code in action
- Enhancements with MCP servers
- Parallelizing Claude Code
- Automated debugging
- Computer Use
- How Computer Use works
- Qualities of agents

MCP in the second title stands for Model Context Protocol, which the same course covers in the module immediately before Agents.